**Three Parties, Three Sets of Duties**

When a company uses Claude through a software vendor's product and applies to Anthropic from the vendor's link, the outcome depends on work by all three parties. Two benefits are at stake for the company's internal-use requests: Enterprise Frontier Safeguards (EFS, in beta) and the data retention exemption. The exemption concerns Covered Models, meaning the models that require data retention, and lets them run under the vendor's Legacy zero data retention (Legacy ZDR).

| Party | Its part |
| --- | --- |
| Anthropic | Reviews each application, which can take several weeks |
| Vendor | Must support EFS for the company's requests to get EFS |
| Vendor | Must have Legacy ZDR and have completed its own steps with Anthropic for the exemption to apply |
| Vendor | Helps the company set up its bucket and key for EFS |
| Company | Must be an established organization that Anthropic can verify from public records |
| Company | Holds its own bucket and key under EFS |
| Company | Has its team review each Safety Case |

The table shows why approval alone doesn't settle coverage. An approved company whose vendor lacks Legacy ZDR gets no exemption through that vendor, and one whose vendor doesn't support EFS gets no EFS there.

Two gaps remain whatever each party does. Cyber Verification Program requests are excluded from the exemption, although that program can be combined with EFS. Enterprise Data Controls doesn't cover requests sent through a vendor.

Anthropic's review is skipped in one case. A company that Anthropic has already approved doesn't submit the application; it links its organization and goes on to finish setup.